**Two ways a program reaches groups in Claude Enterprise**

Programs that Anthropic issues to a Claude Enterprise organization apply to members through roles, and who builds the role depends on the program. For certain programs the organization puts the grant on one of its own roles. For others, Anthropic supplies the role: its grants are locked against edits, and the organization's task is to assign groups to it. A role of this second kind is recognizable by the text "Granted by Anthropic and managed centrally. These grants are read-only."